**Go, Claude Managed Agents: what's the streaming method for a session thread's events, and does it match the session-level one?**

Both are named `StreamEvents`. The difference is the path:

```
client.Beta.Sessions.Events.StreamEvents           // session events
client.Beta.Sessions.Threads.Events.StreamEvents   // session thread events
```

Developers often expect `Stream`, because Python and TypeScript call these methods `client.beta.sessions.events.stream` and `client.beta.sessions.threads.events.stream`. Capitalizing `stream` gives the wrong Go name. The neighboring methods do translate directly: `Sessions.Events` also has `List` and `Send`, and `Sessions.Threads.Events` also has `List`. All of them are under `client.Beta` because Managed Agents is in beta.